A 400 error greets the first request of a museum guide app whose developer marked every tool `defer_loading: true`, intending to reveal each one as visitors enter a gallery. The app uses `claude-opus-5-6` through the Messages API.

A `tools` array should hold at least one non-deferred tool, meaning one offered from the start; a tool search tool qualifies. When all tools are deferred, the request is rejected with a 400 unless two conditions are both met: it sends the `inline-tools-2026-09-15` beta header, and `messages` contains a `tool_addition` block. Even then there is a price, because the first tool defined by value (a full definition inside a system message) causes one full prompt cache miss. Leaving something like a floor-map tool undeferred avoids both outcomes. The beta header works on the Claude API, Claude Platform on AWS, Claude Models on Google Cloud (Anthropic managed) and Microsoft Foundry.